**Preparing a Salesforce org to accept Claude Desktop**

Before Claude Desktop can connect to a Salesforce org, a Salesforce admin has work to do inside the org. The admin activates the MCP server named **Salesforce** and registers Claude Desktop as an agent. For that registration, the right choice is an agent running locally on each user's machine rather than on a provider's server, with `http://localhost:53280/callback` entered as the Redirect URL. The registration takes place in Salesforce's Headless Toolkit App.